**24 hours to the sponsor, typically 5-10 days to the IRB**

When an unexpected, research-related event suggests greater risk than was known, two clocks start. The trial sponsor hears within 24 hours and then decides if FDA reporting is required, while the institutional review board (IRB) sets its own deadline, typically 5-10 days. The written record has five parts: a description, an analysis against the defining criteria, steps to prevent recurrence, impact on research and participants, and any protocol amendments or corrective actions. This is the handling of unanticipated problems in protocol Section 8.4 of Anthropic's clinical-trial-protocol skill.